**Fields common to MCP results**

When a Model Context Protocol (MCP) request succeeds under protocol version 2026-07-28, the returned result object has a shared shape. One field is mandatory: `resultType`, a string. One named field may be omitted: `_meta`, which carries metadata as a `ResultMetaObject`. Beyond those two, the object can hold additional keys whose values are typed `unknown`. A minimal result is therefore just the following object.

```json
{ "resultType": "complete" }
```

The schema calls this set of common result fields `Result`.